**The internal server ships skills, but nobody sees them**

Mei built an MCP server for her insurance company's tooling team and included skills with it. Colleagues on the company's Team plan connect to the server from Claude Code, yet the skills aren't available.

The setting involved is `disableDirectMcpSkills`, which controls skills from MCP servers other than claude.ai connectors. Setting it to `false` turns those skills on for Team and Enterprise plans or for a cloud provider, and `true` turns them off.

```json
{
  "disableDirectMcpSkills": false
}
```

Mei needs an administrator for this, because Claude Code reads the key only from a managed source, meaning settings the organization deploys. In user or project settings files it has no effect. Versions matter too: skills from MCP servers require Claude Code v2.1.331 or later, or v2.1.347 or later on a cloud provider.